`invalid_request_error` awaits any computer use agent loop that reads only the first `tool_use` block of a response. The agent loop is the cycle of running calls from `computer_toolset_20260801` and sending results back to the Claude API. A response can hold several calls, known as a batch action, and a request that leaves any of them without a `tool_result` is rejected. The failure shows up on the loop's next API call, so the application has to iterate over every `tool_use` block and answer each one.